**Q: Which Claude Compliance API operations are off limits unless I hold a Compliance Access Key?**

Among others, the ones that touch content. A Compliance Access Key, carrying the relevant scope, is required to:

- read chat content, files, and project attachments;
- delete chats, files, and projects on demand;
- list the sessions users run in Claude apps and agents, such as Cowork and Claude Code, and retrieve the transcripts.

An Admin API key, the other key type the Compliance API accepts, can query the Activity Feed of organization events but doesn't cover those operations. Keep in mind as well that the content endpoints serve Claude Enterprise data only. A standalone Claude Console organization, one with no parent organization, sits outside any Claude Enterprise tenant and uses Admin API keys.